A car-wash chain first connected Claude agents to its private queue-length MCP server from the organization's default workspace, with automatic credentials. Now a developer is repeating the setup in a separate kiosk workspace and plans to copy the configuration unchanged.

For MCP tunnels on Claude Platform (research preview) with programmatic access, a workspace other than the default needs two extra steps. The Tunnels API authorizes against the workspace memberships of the service account behind the federation rule (the rule with the `workspace:manage_tunnels` scope). So the developer must:

1. Add that service account to the kiosk workspace.
2. Pass the workspace ID when deploying the tunnel stack, the software that runs inside the network.

The setting's name depends on the deploy method:

| Deploy method | Setting |
| --- | --- |
| Helm | `api.wif.workspaceId` |
| Docker Compose | `ANTHROPIC_WORKSPACE_ID` |